**Q: How do identity provider connections being added or removed show up in compliance activities?**

The Compliance API feed at `GET /v1/compliance/activities` uses three `org_idp_connection_*` types, where "idp" stands for identity provider. `org_idp_connection_created` is logged when a connection is added to the parent organization, and `org_idp_connection_updated` when a connection's settings are changed. `org_idp_connection_deleted` is logged when a connection is removed from the parent organization.

The deletion event covers more than the connection itself: the settings that referenced the connection are removed along with it.

```http
GET /v1/compliance/activities?activity_types[]=org_idp_connection_created&activity_types[]=org_idp_connection_updated&activity_types[]=org_idp_connection_deleted
```